**We're pinned to an older `@anthropic-ai/sdk`. Anything to inspect between turns when streaming Claude tool calls?**

Yes: the stop reason. Releases before 0.121.0 run a turn's tools even when that turn ended badly, so your TypeScript code has to catch those turns. After the events of each tool runner iteration, get the completed message:

```typescript
for await (const messageStream of runner) {
  for await (const event of messageStream) { /* show output */ }
  const message = await messageStream.finalMessage();
  // inspect message.stop_reason before the runner continues
}
```

`runner` is a `client.beta.messages.toolRunner` created with `stream: true`. Look for three outcomes in `stop_reason`: `max_tokens` on a message that includes a `tool_use` block, `refusal`, and `schema_enforcement_failed`. In each case, stop the loop so the turn's tools do not run.